**Key rotation is coming up at our identity provider. What should I verify in the JWKS so that Claude Platform OAuth keeps accepting our client assertions?**

Check three things in your JWKS, the published key set used to verify the assertions.

1. Every signing key has a `kid` (key ID). A single key without one makes the whole set unusable, including the keys that are labeled properly.
2. The `kid` in each assertion's header names a key that is in the JWKS. An assertion that points at a key missing from the set breaks this rule.
3. When the named key declares an `alg`, that value is the algorithm that signed the assertion. A key marked `ES256` goes only with `ES256` signatures.

These rules apply to Claude Platform OAuth in beta and can change.